An in-house lawyer at a kitchen appliance maker has three patents that might cover a new blender motor. She wants to know what a quick first look leaves unsettled, so that she can decide what to send to outside patent counsel.

The `fto-triage` skill, in the ip-legal plugin of Anthropic's claude-for-legal repository, produces that list. The skill is a structured first look at potentially blocking patents, not a freedom-to-operate (FTO) opinion. It tells Claude that every patent surfaced in the triage should produce a list of open questions that a real FTO study would answer, and its instruction for them is short: "List them plainly." The triage does not resolve these questions. It records them under the Open questions heading of its memo. She starts it with the command below, and the skill then asks for the product details at intake.

```
/ip-legal:fto-triage
```